A software team lead has just been told that her group will build a login system, and several of her developers already use Claude Code in their daily work. She wants to know whether there is a ready-made add-on that brings Duende know-how into that tool, so her team isn't starting from nothing.

The answer is Duende Agent Skills, a plugin listed in the Claude plugin marketplace on claude.com under the identifier duende-skills. It provides Duende development skills and agents for Claude Code. She can find its listing at https://claude.com/marketplace/plugins/duende-skills, where the page offers an install option and a link to view the plugin's source. Because the plugin is built for Claude Code, it fits the tool her developers already have open, and she can review the source before deciding to roll it out to the team.